# Design note: moving our weekly status to Claude Tag

**Proposal.** Have Claude Tag draft the weekly status. This requires Claude Tag in our team channel and our tracker connected. A routine, which is work Claude performs on a schedule, then gathers the week's information and posts a draft digest in the channel.

**Setup cost.** One message, sent one time in the channel. After that, Claude posts a digest every week.

**Inputs.** The digest is built from the channel's threads plus the tickets and pull requests linked in them. We should keep linking tickets and pull requests in the threads where we discuss them.

**Lifetime.** The routine continues on its schedule, every Friday in our case, until someone in the channel changes it or pauses it. Nobody has to request each week's digest, and someone has to act when we want the posts to end.

**Review.** The post is a draft, and it goes to the team channel first. Anyone on the team can reply there to correct it. The project lead forwards it on afterward.

**Check before forwarding.** For each entry that the digest lists as still open, the person forwarding it opens the underlying ticket and confirms its state.

**Who does what.**

- Claude Tag gathers the material and posts the draft on schedule.
- Team members read the draft and reply with corrections.
- The project lead confirms the tickets behind open items and forwards the status.